During a live Zoom Video SDK session, a Unity app controls its local media and reflects changes in its scene. Starting and stopping local media goes through the wrapper APIs, while participant and media updates are applied to the scene's objects. Both activities come after the join. The partner-built Zoom plugin for Claude, in the anthropics/knowledge-work-plugins repository, sets out this in-session phase in its Unity Lifecycle Workflow.